**Q: I've integrated plenty of SDKs, so skip the basics. What happens between the help button click and the co-browsing session starting in the Zoom plugin's form sample?**

In the Form Completion Assistant quick start of the partner-built Zoom plugin (Anthropic's knowledge-work-plugins repository), the click handler POSTs to a server endpoint, `/api/form-assistance-token` in the example. The body carries `role: 1`, the form type, the current step and a user ID. The returned token goes to `start` on `sessionRef`, which holds the Zoom Cobrowse SDK session object stored at initialization.

```javascript
const response = await fetch("/api/form-assistance-token", {
  method: "POST",
  headers: { "Content-Type": "application/json" },
  body: JSON.stringify({
    role: 1,
    formType: "loan_application",
    currentStep: currentStep,
    userId: getOrCreateUserId()
  })
});

const { token } = await response.json();
sessionRef.start({ sdkToken: token });
```